# Troubleshooting: a Claude agent exits with a traceback when a tool fails

**Applies to:** hand-written tool-use loops on the Claude API with the Anthropic Python SDK.

**Symptom.** A user asks a calendar agent running `claude-opus-5-6` to book a meeting for 15 people. The program stops with a `ValueError`, and the user gets no reply.

**Cause.** The dispatcher raises and nothing catches the exception:

```python
def run_tool(name, tool_input):
    if name == "create_calendar_event":
        if "attendees" in tool_input and len(tool_input["attendees"]) > 10:
            raise ValueError("Too many attendees (max 10)")
        return {"event_id": "evt_123", "status": "created", "title": tool_input["title"]}
    raise ValueError(f"Unknown tool: {name}")
```

Raising is fine, both for the attendee check and for the unrecognized name. What is missing is the code that converts the exception into a `tool_result`, the block that answers Claude's `tool_use` request.

**Fix.** Catch the exception per call and report it with the `is_error` flag. Here `block` is one `tool_use` block from `response.content`, and `tool_results` is the list sent back in the next user message:

```python
try:
    result = run_tool(block.name, block.input)
    tool_results.append(
        {"type": "tool_result", "tool_use_id": block.id, "content": json.dumps(result)}
    )
except Exception as exc:
    tool_results.append(
        {"type": "tool_result", "tool_use_id": block.id, "content": str(exc), "is_error": True}
    )
```

The same treatment covers other failures, such as a malformed date.

**After the fix.** `claude-opus-5-6` receives the flag along with the text "Too many attendees (max 10)". It can now explain the cap and propose two sessions, or ask the user to pick the 10 most important invitees. In general, an error result lets it correct its input and try again, request clarification, or describe what could not be done.